`/deep-research`, Claude Code's bundled research workflow, is run by typing the command followed by a question:

```text
/deep-research What changed in the Node.js permission model between v20 and v22?
```

Claude Code then asks whether to allow the workflow, and selecting **Yes** continues. The exact prompt depends on the permission mode. The command needs the WebSearch tool and dynamic workflows, which are available on all paid plans (on Pro, via `/config`), with Anthropic API access, and on Amazon Bedrock, Google Cloud's Agent Platform and Microsoft Foundry.